**Q: I'm new to the Claude API and writing in Rust. My code already uses the beta messages client. Is there a call there that tells me how many tokens a message adds up to?**

Yes. The Anthropic Rust SDK has a token counting method on the beta messages resource: `client.beta().messages().count_tokens(MessageCountTokensParams)`. It sends `POST /v1/messages/count_tokens`, and awaiting it returns a `BetaMessageTokensCount`.

```text
count_tokens(MessageCountTokensParams)  POST /v1/messages/count_tokens  -> BetaMessageTokensCount
```

The method has its own params type, `MessageCountTokensParams`, which is distinct from the `MessageCreateParams` that `create` takes. The non-beta `client.messages().count_tokens` calls the same path but returns `MessageTokensCount`, without the `Beta` prefix.